**Q: Switching to a cheaper model looks like our biggest Claude API win, so I made it change number one in the report. Fine?**

Move it to the end. A Claude API cost-optimization report numbers its proposed diffs in application order: free wins first, then effort and budgets, then model changes.

Free wins are prompt caching, input-token hygiene, loop hygiene, output-token hygiene and batch processing, which lower spend without lowering output quality. Effort, budgets and model choice are tradeoffs. Each one changes what the model can do, and overshooting costs quality. A plan with a caching fix, an `effort` reduction and a model swap is therefore numbered 1, 2 and 3 in that sequence, whatever the size of each saving. The size of the model swap still shows in the ranked shortlist, which is sorted by savings ceiling.